A steady stream of requests is one of the recommended ways to raise prompt cache hit odds in Claude's Message Batches API. Cache entries have a 5-minute lifetime, and continuous traffic keeps them from expiring. The technique improves the likelihood of hits without guaranteeing them, because batch requests are processed asynchronously and concurrently and cache hits stay best-effort.